Picture a Claude Enterprise MCP tunnel with one install on Helm and another on Docker Compose, plus an added host. To list the certificate authorities (CAs) in use, the administrator targets the Helm install with that install's own name and cluster context, and targets the Docker Compose install from that install's own deployment directory. The added host uses its first host's CA. Each of these lookups is the step of printing the CA fingerprint.